# Worked example: first day in a freshly cloned project

A developer clones a repository to `/Users/you/project` and hasn't yet accepted Claude Code's workspace trust dialog there, the prompt through which you mark a directory as trusted.

**Step 1.** She starts Remote Control server mode and logs its output:

```bash
claude rc > rc.log
```

Because standard output is redirected, `claude rc` (the alias of `claude remote-control`) can't ask about trust. It exits with code 1 and `Error: Workspace not trusted`.

**Step 2.** Without the redirect, the command asks `Trust <directory>?`. She presses Enter out of habit, which declines just as `n` would. A `Remote Control did not start` message names the directory, and the exit code is 1. Running `claude rc` again would let her answer `y`.

**Step 3.** She turns to a review and saves the findings:

```bash
claude ultrareview --json > findings.json
```

Output to a file again means standard output isn't a terminal, so the run ends with `Error: Workspace not trusted` and exit code 1 before the review begins.

**Step 4.** Running plain `claude ultrareview` brings up `Trust <folder>? [y/N]`, and she leaves for a meeting. After 5 minutes it prints `No answer in time.` followed by `Error: Workspace not trusted`. Had she typed `n` or pressed Enter, it would have printed `Ultrareview did not start: <folder> is not trusted`. Either outcome means exit code 1 and no review; rerunning and answering `y` starts it.

**Resolution.** She runs `claude` in the project from a terminal and accepts the trust dialog. She then reruns her original redirected commands from steps 1 and 3, which is the documented fix for both errors.